**Why the error rate is compared in percentage points**

Any rise from an error rate of `0` is infinite when expressed as a relative change, and `0` is what a healthy reference run normally shows. For that reason the MCP Inspector, when comparing a load run with a saved summary, measures the error rate's movement in percentage points. Relative change is kept for the other three figures: the p50 and p99 latencies of calls that succeeded, and successful calls per second (`okThroughput`). These four make up the comparison that `--load-baseline` performs.